Data Integrity Rules 3 and 4 of the S&P Global tear-sheet skill, in the partner-built plugin within Anthropic's anthropics/financial-services repository, deal with dates and periods. Rule 3, "Dates matter," has Claude note the fiscal year end or reporting period and not assume that calendar year equals fiscal year; market data such as stock prices and market cap should include an "as of" date. Rule 4, "Don't mix reporting periods," requires distinct labels, for example for FY2023 revenue and LTM (last twelve months) EBITDA.